**One service still calls a Claude 4.6 model on Amazon Bedrock. Is it safe to include in our company-wide SDK upgrade?** Everything else is going to Claude API version `2026-10-21`.

Leave that service out for now. On Amazon Bedrock, `2026-10-21` is available only for Claude 4.7 and later models, so calls to a model numbered 4.6 or lower must stay on the API version they use today. If the service uses an Anthropic SDK, keep it on its current SDK version. If it sets the API version itself, keep sending the version it sends today.

To bring the service along, change the model first: switch those Bedrock calls to a Claude 4.7 or later model, and then move them to `2026-10-21`.